A startup sells automated code migrations and works out what each job cost. Its script multiplies every token in a session by the main model's price, and the result is off for jobs where the agent asked a second model to review its plan.

The gap comes from the advisor. In Claude Managed Agents (beta), an advisor is a model that the primary thread consults mid-turn, and each consultation is billed at that advisor model's rates. With a `claude-sonnet-5` agent and a `claude-opus-5-6` advisor, consultation tokens carry the Claude Opus 5.6 price.

These tokens are reported in two places: in the usage of the advisor thread, and within the session's usage totals. The script should price the advisor thread's tokens separately and avoid adding them on top of session totals that already contain them. If the job has a session budget, consultations draw it down too, at the advisor model's list price.